A procurement analyst whose company negotiated a discount notices that Claude's Slack usage counts toward the monthly cap at a higher amount than the discounted rate would give. He wonders whether the discount was lost.

The date and the usage page explain it. Before January 1, 2027 (UTC), Claude Tag spend limits count usage at list price. Starting January 1, 2027 (UTC), most organizations' spend limits count usage after any negotiated discount. Because that change covers most organizations and not all, he should check `claude.ai/admin-settings/usage/claude-tag`. If the page says it shows "list-price spend," the company's limits count list price. Any discount still applies to the invoice, even when the limit counts list price.